AI Fluency for Creative Work, a Claude Academy course, uses the Two Nested Loops of the 4D Framework in its own way. The inner loop (Description and Discernment) serves to articulate the learner's own creative practice. The outer loop (Delegation and Diligence) serves to make decisions about the role AI plays in that practice.